Three months after a rollout, the engineering VP at a software company still guesses at uptake by asking around at standup. He wants to know who actually picked up Claude Code and Claude Cowork. Analytics chat answers this for organizations on the Enterprise plan, provided his account has analytics dashboard permissions. In the "Analytics Chat" tab he can type "Show me Claude Code adoption," "What percentage of our users are using Claude Code?", "Show me Cowork adoption" or "Which connectors are Cowork users using?" The feature also reports on connectors and skills across the organization, through questions such as "Which connectors are being used?" and "Which skills are being used most?" Claude replies with a chart, table or stat card and a brief written summary.